# Timeline of a team's trial of the Claude apps gateway Terraform module

This sequence follows the AWS ECS Fargate module in `examples/gateway/aws/terraform` of `anthropics/claude-code` from setup to teardown.

**Before the first apply.** The README recommends remote state for teams, so that Terraform state is shared, locked and kept out of git. The team adds a `backend.tf`:

```hcl
# backend.tf
terraform {
  backend "s3" {
    bucket       = "<your-tf-state-bucket>"
    key          = "claude-gateway/ecs"
    region       = "us-east-1"
    use_lockfile = true # S3-native locking (Terraform >= 1.10); or set dynamodb_table
  }
}
```

**At deployment.** The variable `deletion_protection` stays at its default of `true`, so the RDS database and the Application Load Balancer (ALB) are shielded from accidental deletion. The variable also governs RDS `skip_final_snapshot`, and a protected database always leaves a final snapshot.

**When the config changes.** Someone edits `gateway.yaml`. Terraform does not build images, and the edit reaches the container only through a rebuilt one, so the team repeats the docker build and push under a new tag and bumps `image_tag`. A new gateway version ships the same way.

**When a secret rotates.** The service rolls without any rebuild, because the task definition carries a hash of the managed secret values.

**At teardown.** The team now intends to destroy the deployment and sets `deletion_protection = false`. It runs `terraform apply` to record the value on RDS and the ALB, then runs `terraform destroy`. The guard rails are tuned for this outcome: accidental deletion is hard, and greenfield teardown stays easy.